Before joining its Claude organizations together, a company that offers its customers zero data retention (ZDR) should settle whether it wants them joined, as reversing the link isn't something it can do on its own. Staying separate means an acceptance of the ZDR terms in every organization. Joining reduces that to a single acceptance, after a check for reasons to wait. This decision arises when organizations aren't yet linked in Anthropic's Verification Portal, and linking is done at portal.anthropic.com/linked-accounts.